A perfume brand's creative director asks for one cinematic eight-second shot and says outright that she wants Sora 2 for the way it sounds.

This is one of the listed exceptions in the UGC video pipeline of the QuickDesign skill, which normally defaults to `seedance-2.0-r2v`. When the user explicitly wants Sora 2 audio quality for a cinematic single shot of 4, 8 or 12 seconds, the pipeline names `sora2-i2v` instead. The skill's reason is that this model's native mix is cleaner.

There is a cost to the switch. `sora2-i2v` has no `audio_urls`, the audio reference that locks voice character across multi-segment outputs, so the voice-continuity strategy changes. Her eight-second shot fits the allowed durations. Gotchas, prompt skeletons and failure modes for this model are in the card `../models/sora2-i2v.md`.